Naming the audience is a prompting technique for charting data in the Claude app, on web or desktop at claude.ai. When a prompt about an uploaded CSV says who the chart is for, for example "for a committee," that detail shapes how much the chart's labels assume. A researcher asking for a correlation matrix of survey data can end the request with "I'm presenting this to a committee" to give Claude this information.